A senior editor at a trade magazine worries about letting an AI agent draft copy. If a machine changes an article, how does anyone sign off on it or see what was altered? Eric Liu, a Product Manager at Notion, framed his company's role around exactly that gap in Anthropic's customer story on Notion. He pointed to "Approval flows, suggested edits, all those things that humans already understand," and said, "We are the translation layer to agents." The idea is that review mechanisms people already use with each other become the way they check and steer agents. It answers a problem the story identifies: most agent work happens one-to-one, with no visibility into output, no approval workflows and no way for colleagues to step in. Notion runs its agent orchestration on Claude Managed Agents, Anthropic's APIs for cloud-hosted agents.